If a replacement took more than one setup token, all of them need retiring. This applies when you replace the certificate authority (CA) that setup created for a Claude Enterprise MCP tunnel. The right time is after the tool-call test passes; until then, keep the tokens. A Helm install also has any `tunnel-setup` Secret deleted at that stage. For tokens not yet revoked, ask an Owner to revoke them in claude.ai, in the tunnel page's **Setup tokens** section.